**We have two agents: one is a homemade Messages API loop, the other uses the Claude Agent SDK. Can both move to Claude Managed Agents, and how mature is it?**

Both have a migration path. For the custom loop, Managed Agents replaces most of the code that calls the Messages API, runs tools and appends results. For the Claude Agent SDK agent, the concepts of agents, tools and sessions are already familiar, and the difference is where they run: the SDK runs in a process you operate, while Managed Agents runs in Anthropic's infrastructure.

As for status, Claude Managed Agents is a beta feature, and its beta header is `managed-agents-2026-04-01`.